Reading an old Claude thread in Slack won't keep its session from being deleted for inactivity. What keeps it alive is Claude doing work in the session, or something reaching Claude: a message, a reaction, an edit, or a button click. A busy thread also doesn't protect a separate session that Claude started for one part of a task, because that session is judged on what happens in it alone. These rules define activity for the **Retention period for Claude Tag sessions** setting on the Enterprise plan.